**Closing off self-installed add-ins first**

Staff at Greg's architecture studio can install their own Office add-ins. He is about to let the Claude add-in connect with their Office work accounts and wonders whether that freedom matters.

It does. Microsoft sign-in for Claude for Microsoft 365 needs the redirect URI `brk-multihub://pivot.claude.ai` on a Microsoft Entra app, and a sideloaded manifest can request tokens from an app that has that URI. Restricting sideloading is therefore the first setup step, before the URI is added:

- **Excel, PowerPoint, and Word**: after deploying the add-in, turn off Office Store access, then check that members still see the add-in.
- **Outlook**: remove the My Custom Apps role.

Greg shouldn't treat these as complete protection. They limit sideloading but may not block every way to do it.